**Switching off reasoning in a Go ticket sorter**

A help desk team has a Go service that sorts incoming tickets into queues. The job is simple, so the code tells Claude not to reason first by sending `thinking: {"type": "disabled"}`. On the model they have just adopted, the Claude API refuses the request with a 400 `invalid_request_error`:

```text
"thinking.type.disabled" is not supported for this model. Use "thinking.type.adaptive" and to minimize thinking, set "output_config.effort" to "low".
```

This message comes from a model with thinking always on, where thinking can't be switched off. The fix is to leave the thinking setting out of the request, and the model then uses adaptive thinking. In the Go SDK and the C# SDK, the field to omit is spelled `Thinking`; in the request body it is `thinking`. For a light task such as ticket sorting, the team can also follow the message's advice and set `output_config.effort` to `low`.